# Code review: a table of tool overhead constants

This Python module was meant to hold the fixed input tokens that each tool adds to a Claude API request.

```python
OVERHEAD = {
    "computer": 735,
    "text_editor_20250728": 745,
}

def fixed_tokens(tool):
    return OVERHEAD[tool]
```

The agent that calls it runs on Claude Sonnet 5 and declares `computer_toolset_20260801` together with the text editor. The review found three defects.

**The computer entry belongs to older versions.** About 735 tokens per tool definition was measured with `computer_20250124`. That figure, and the 466–499 tokens of system prompt overhead that go with it, apply to `computer_20251124` and `computer_20250124` only. The toolset with default members costs about 4,590 tokens on Claude Sonnet 5, slightly above the roughly 4,520 on other supported models.

**The editor entry ignores the model.** One version string has two values: 745 is correct for Claude 4.6 and earlier models, whereas Claude 4.7 and later models and Claude Mythos Preview need 974.

**The function prices a single tool.** The computer use figure doesn't cover bash or text editor tools used beside it, since those have token costs of their own. The caller needs a sum.

```python
SONNET_5_OVERHEAD = {
    "computer_toolset_20260801": 4590,  # approximate, default members
    "browser_toolset_20260801": 6670,   # approximate, default members
    "text_editor_20250728": 974,
}

def fixed_tokens(tools):
    return sum(SONNET_5_OVERHEAD[t] for t in tools)
```

For the agent's two declarations, the result is 5,564, which is an approximation. The browser entry was added for later use, and it too is specific to Claude Sonnet 5: other supported models take about 6,610.